# Pre-flight checklist for a streaming request with server-side fallback

Four things need to line up before a streamed Claude request can use server-side fallback, the beta feature in which one API call retries a refused request on another model.

**1. Platform.** Confirm that traffic goes to the Claude API or to Claude Models on Google Cloud (Anthropic managed). Both offer the feature in beta.

**2. Model.** Find the requested model in this table of supported IDs.

| Family | Supported IDs |
|---|---|
| Fable | `claude-fable-5-2`, `claude-fable-5-1`, `claude-fable-5` |
| Mythos | `claude-mythos-5-2`, `claude-mythos-5-1` |
| Opus | `claude-opus-5-6`, `claude-opus-5-5`, `claude-opus-5` |
| Sonnet | `claude-sonnet-5-6`, `claude-sonnet-5-5` |

**3. Request shape.** In the Python SDK, the call goes through `client.beta.messages.create`. It carries `fallbacks="default"`, lists the beta header `server-side-fallback-2026-07-01` in `betas`, and sets `stream=True`.

```python
client = anthropic.Anthropic()

stream = client.beta.messages.create(
    model="claude-opus-5-6",
    max_tokens=1024,
    fallbacks="default",
    messages=[
        {
            "role": "user",
            "content": "How do I prevent buffer overflows in C?",
        },
    ],
    betas=["server-side-fallback-2026-07-01"],
    stream=True,
)
```

The returned `stream` is iterated with `for event in stream:` to receive events one at a time.

**4. Event handling.** Streaming adds a wrinkle: the second model can take over when text from the first is already on the user's screen. The handover is marked by a content block of type `fallback`. Code that records which model wrote the response must look for that block rather than assume the value passed in `model`. The handler also needs a path for the stop reason `refusal`, which means that no model answered and the streamed text should be discarded.